A weather bulletin generator for sailors keeps its wording steady by lowering randomness on every call. Its developer tries `claude-opus-4-8` through the OpenAI SDK and gets a 400 error with `temperature` at 0.3. She removes it, sets `top_p` to 0.8 as a substitute, and receives another 400.

Both failures follow from rules in Anthropic's OpenAI SDK compatibility layer, which accepts OpenAI-style requests on behalf of the Claude API. On Claude 4.7 and later models and on Claude Mythos Preview, any `temperature` below 1 is an error. On the same models, `top_p` is an error unless it equals its default, `0.99`. The right request leaves out both fields:

```python
response = client.chat.completions.create(
    model="claude-opus-4-8",
    messages=[{"role": "user", "content": "Write today's harbor bulletin."}],
)
```

Here `client` is the OpenAI Python client configured with `base_url="https://api.anthropic.com/v1/"` and a Developer API key from the Claude Console.